One decision comes early when you build a shopping or merchant agent on Claude: whether tooling generates the agent for your systems or your developers modify reference code directly. Both choices are open to users of Claude for commerce, the open-source blueprint on GitHub. Its bundled Claude Code plugin handles the generated route, and manual adaptation of the reference implementation is the alternative. Whichever you choose, you are working from a reference to fork, because Claude for commerce is neither a hosted service nor a supported product.